The brand-review skill, one of the skills in the marketing plugin of Anthropic's knowledge-work-plugins repository, advises brands to identify terms that competitors have coined and should be avoided. Its stated reason is "to prevent reinforcing their positioning". The advice appears under the heading "Competitor and Category Terms", next to guidance on category framing and differentiation language.